The purpose of `system.message` in Claude Managed Agents is to change an agent's behavior after a session is already underway. An application sends this event to give the agent a different persona, revise its constraints, or hand it context fetched at runtime. Editing the agent definition's `system` field is not an alternative, since that field is fixed for as long as the session lasts. The event works only when the agent's primary model is Claude Fable 5, 5.1 or 5.2, Claude Mythos 5, 5.1 or 5.2, Claude Opus 4.8 or later, Claude Sonnet 5.5 or later, or Claude Haiku 5.5.